**Silly question maybe, but a listener has an ID, a name and a file name. Should they all be the same string?**

They follow different conventions in the Claude Agent SDK email-agent demo, where a listener is a TypeScript file that reacts to email or scheduled events. The `id` in `config` should be descriptive and unique among listeners. The `name` should be human-readable, since the UI displays it. The file name should be kebab-case (lowercase words joined by hyphens) and match the listener's purpose. One of the demo's examples lives in `boss-urgent.ts` with this config:

```typescript
export const config: ListenerConfig = {
  id: "boss_urgent",
  name: "Boss Urgent Watcher",
  enabled: true,
  event: "email_received"
};
```